**Narrowing the session list, reporting across sessions, compressing context**

To show only the sessions for one directory in Claude Code's agent list, version 2.1.141 supplied `claude agents --cwd <path>`. For a problem that stretches beyond the current session, a report can attach recent sessions from either the last 24 hours or the last 7 days through:

```
/feedback
```

Shrinking older context without altering the latest turns is handled in the Rewind menu, by the entry 2.1.141 added under the label "Summarize up to here".